**Is it safe to assert that `thinking` is non-empty when I asked for summaries and nothing went wrong?**

*My validator rejects blank thinking blocks before saving history. Seems like a reasonable sanity check?*

Remove that check. With `display: "summarized"`, the Claude API can return a thinking block with no summary even when the response ends normally, so your code should always accept an empty `thinking` field.

What matters is the `signature`, which holds the full thinking in encrypted form. A block that has one is valid and goes back as usual. In Python, with the response parsed as JSON:

```python
messages.append({"role": "assistant", "content": response["content"]})
```

Keep `content` unchanged. Sending every thinking block of the turn in progress is required when you return tool results, and text added to an empty block is ignored.